# Four identifiers around a session file

Working with files in Claude Managed Agents (beta) involves several IDs, and each call expects a particular one. The examples use the Python SDK.

**The uploaded file's ID.** An upload through the Files API returns `file.id`. This value is passed as `file_id` to place the file in a session's sandbox, including in a session that is already running:

```python
resource = client.beta.sessions.resources.add(
    session.id,
    type="file",
    file_id=file.id,
)
```

**The session copy's file ID.** Mounting creates a second `file_id`, which references the instance of the file inside that session. Copies of this kind fall outside your Files API storage limits.

**The resource ID.** The `add` call above returns a resource with an `id` that looks like `sesrsc_01ABC...`. Listing a session's resources returns these IDs too. Removal is keyed on this value, through `DELETE /v1/sessions/{session_id}/resources/{resource_id}` or the CLI command `ant beta:sessions:resources delete`:

```python
client.beta.sessions.resources.delete(resource.id, session_id=session.id)
```

**The session ID.** Besides naming the session in the resource calls, it serves as the `scope_id` filter on `GET /v1/files`, which narrows the list to files scoped to that session. The filter requires the `managed-agents-2026-04-01` beta header, passed explicitly:

```python
files = client.beta.files.list(
    scope_id="sesn_abc123",
    betas=["managed-agents-2026-04-01"],
)
```

On the command line, this listing is `ant beta:files list`.

| Identifier | Role |
|---|---|
| Uploaded `file.id` | Passed as `file_id` to mount or add a file |
| New `file_id` | References the session's copy |
| Resource `id` | Removes the file from the session |
| Session ID | Selects the session and acts as `scope_id` |